A frontend developer building a voice-note demo speaks for half a minute into the browser. The first five seconds come back as text, and every piece after that returns empty. His code starts one recording with `MediaRecorder.start(timeslice)` and uploads each chunk to Zoom Scribe as it arrives.

The Scribe runbook in the partner-built Zoom plugin for Claude lists this symptom, chunk 1 working and chunk 2 onward empty, as a recorder/container boundary issue. It warns against assuming that later chunks from `MediaRecorder.start(timeslice)` will always be independently transcribable. The fix for browser microphone capture is to rotate the recorder per chunk, meaning restart it each time, so that every uploaded blob is a standalone file. He changes the loop to end one recording and begin a new one for each chunk before uploading.